After weeks of drafting, a product counsel at a consumer electronics maker has finished the policy revision that a new rule called for. The item still appears among the team's outstanding work, and he wants it marked as done with a record of how it was resolved.

He uses the `/gaps` skill of the Regulatory Counsel plugin (regulatory-legal) in Anthropic's claude-for-legal GitHub repository. The skill tracks gaps, the mismatches found when new regulations are compared with the policy library, until they are closed. He runs it with the close option, putting the gap's identifier in place of `GAP-ID`:

```
/gaps --close GAP-ID
```

With `--close`, the skill tells Claude to mark that gap closed with a resolution note. Closing is separate from `--accept GAP-ID`, which records a risk acceptance and sets the status to risk-accepted.